**Three Zoom Scribe symptoms and what they mean**

Missing transcripts for only some files in a Zoom Scribe batch are a reason to look at `/jobs/{jobId}/files` first, before sending the entire batch again. A reverse proxy limit, not Scribe itself, explains a fast mode `413 Request Entity Too Large` that arrives before the application has logged anything. A wrong request body or wrong config fields explain a fast mode schema error. All three diagnoses come from the fast decision tree in the Scribe 5-Minute Preflight Runbook, part of the Zoom plugin for Claude.